Instructions against thinking, meaning any prompt line that tells the model not to think, raise the chance that internal tags such as `<thinking>` appear in response text while thinking is off. On the Claude API this holds for Claude Opus 5 with `{"type": "disabled"}` and equally for Claude Sonnet 5.5 with `{"type": "between_tools"}`. A developer who must keep thinking off should take such lines out. If thinking can be on, the recommended fix is adaptive thinking at a lower effort level.